Not sure whether a colleague already signed out a Claude Enterprise member? Sending the request anyway is safe. With nothing remaining to end, the answer is simply 200, and if the person has picked up a new session, trusted device, or OAuth token in the meantime, that goes too. The same approach finishes a job interrupted by a 503, the status for a temporarily unavailable service, since completed steps aren't undone. This retry behavior belongs to the Admin API's beta `POST /v1/organizations/users/{user_id}/sign_out`.